**`claude-mythos-5-2`: confirm access first**

`claude-mythos-5-2` is the model ID of Claude Mythos 5.2, the counterpart to Claude Fable 5.2 with the same capabilities. It is offered only to organizations verified through Anthropic's verification programs, of which the Cyber Verification Program is one example. A team on Claude Mythos 5 should establish that its organization has access to Claude Mythos 5.2 before making this Python change:

```python
model = "claude-mythos-5"  # Before
model = "claude-mythos-5-2"  # After
```